How many tools should stay loaded when a Claude agent defers most of its catalog? The recommended number is 3 to 5, chosen as the tools the agent uses most. A loaded tool is available for Claude to call right away, while a deferred one has to be found by a search first. In a Claude API request, those few tools go without `defer_loading`, and the remaining definitions sit behind tool search.